**Q: When I ask Claude Tag to file a Linear ticket, it acts through my Linear login, right?**

No. The Claude Tag Linear connector uses a credential that belongs to Claude, not the credential of the person who made the request or any other member. An admin supplies that credential as a Linear personal API key when adding the connector, ideally one created from a dedicated Linear seat for Claude. Whoever asks for a ticket or a status update in a thread, the call to Linear goes out with Claude's key, and with a dedicated seat the activity shows under that seat in Linear's audit log.